Four events leave one kind of record about a security control attestation in claude.ai undeleted: clearing the attestation, replacing it, deleting the attester's account, and deleting the organization. The record shows who attested on the Security posture page. It never contains the written comment saved with the attestation. It exists apart from the attestation, and the place that can hold it is the Activity Feed.